Nine values describe each evaluated task in the Claude Cookbook tool evaluation notebook of September 10, 2025 (Python, `claude-sonnet-4-6`). `prompt` is the task text, `expected` is the correct answer, `actual` is the agent's answer and `score` is the exact-match result. Elapsed seconds for the task go in `total_duration`, per-tool metrics in `tool_calls` and the total number of calls in `num_tool_calls`. The agent's account of its steps appears as `summary`, and its critique of the tools as `feedback`. All nine are keys of the dictionary returned by:

```python
evaluate_single_task(task, tools, task_index)
```